**Q: I spent an hour with Claude Code agreeing on a design, then ran my skill that has `context: fork`. It knew nothing about our discussion. A fork copies the conversation, doesn't it?**

The name is misleading here. A skill with `context: fork` in its frontmatter doesn't run in a fork of the current conversation. Claude Code starts a new subagent, gives it the skill content as its prompt, and leaves your conversation history out.

Forking the conversation is a separate feature, and that one does hand the subagent everything you've discussed so far. When a task depends on that history, as your design work does, fork the conversation instead of using `context: fork`. Keep `context: fork` for skills whose instructions are complete without the chat.